A consultant in an overseas office of a multinational reads about an AI effort that took off in the American business and asks whether anything like it is meant to reach colleagues abroad. For PwC's use of Claude Code, partner Ussama Baggili addressed this when Anthropic asked him what was next. He said the idea was becoming global, and he framed the next step as open questions rather than a finished plan: "how do we keep this going? How do we take this across all of our offerings for our 400,000 people and repeat the success we are witnessing in the US?" The success he pointed to was in the US, and the scope he named covered every PwC offering and the firm's 400,000 people.